**`organization_type_not_supported` and `parent_organization_required`**

`organization_type_not_supported` and `parent_organization_required` are the two specific error codes that the Claude API's Get RBAC Role endpoint returns with HTTP status 400. Each appears as the value of `error.details.error_code` in the response body. The endpoint, `GET /v1/organizations/rbac_roles/{rbac_role_id}`, retrieves a role-based access control (RBAC) Role by ID and is part of the RBAC Roles API, which only Claude Enterprise organizations can use.